**Design note: how the Email Thread Visualizer separates data from display**

The Email Thread Visualizer is one of the use cases in the undated UI state proposal for the Claude Agent SDK email agent demo. The proposal is a TypeScript design with an unchecked implementation checklist.

One state feeds two views. The state has the ID `thread_visualizer`, lives in `thread-visualizer.ts`, and starts as `{ threads: [] }`. The listener `thread-builder-listener.ts` builds thread relationships. `thread-graph.tsx` draws a D3 graph, and `participant-network.tsx` shows a network of participants. The actions `archive-thread.ts` and `mute-thread.ts` archive an entire thread and mute a conversation.

The link between a view and its data is the `stateId` field:

```typescript
interface ComponentTemplate {
  id: string;
  name: string;
  description?: string;
  stateId: string; // Which UI state this component uses
}

interface ComponentInstance {
  instanceId: string;
  componentId: string;
  stateId: string;
}
```

Templates for both views would name `thread_visualizer` as their `stateId`.

A React component gets a narrow interface, `ComponentProps<T = unknown>`, with two members. `state: T` is the typed UI state, here `ThreadVisualizerState`. `onAction: (actionId: string, params: Record<string, unknown>) => void` lets the component trigger an action with parameters, which is how a button in the graph could start archiving or muting.

Two planned managers sit on either side of this split. `UIStateManager` handles get and set, with templates discovered from files in `ui-states/`, hot reload for them, and GET/PUT HTTP endpoints for the state. `ComponentManager` covers the component side, with file-based discovery in `components/`.